A system message in a Claude API conversation is suitable for a file only if the developer alone controls that file. A user message can carry a file that the user expects Claude to follow. A `tool_result` block is the sole destination for a file or stored memory that the user wouldn't expect Claude to trust, and this applies to its first version as well as later ones. Trust, in other words, decides which of the three places the content goes.